**Q: What did Rakuten count as its biggest productivity gain from Claude Fable 5? And do their agents learn anything from one run to the next?**

Yusuke Kaji, General Manager of AI for Business at Rakuten, called not having to jump in and steer mid-run the biggest productivity win of all. With Claude Fable 5, the absolute number of tasks kept climbing, while the tasks that truly needed a human stayed at a focusable level. The agents also carried memory between runs. In Anthropic's July 2026 article, Kaji said: "Our agents with memory remember what went wrong in past sessions and avoid repeating those mistakes."